**Lecture notes: asking Claude for evidence before conclusions**

A task over a long document usually depends on a small share of its text. Grounding in quotes is a prompting technique for that situation on current Claude models, including Claude 4.6 and later models and Claude Haiku 4.5.

1. **Step one: extract.** Claude is asked to quote the relevant passages, for instance inside `<quotes>` tags.
2. **Step two: perform.** Claude carries out the task based on those passages, for instance inside `<info>` tags.

The purpose is focus: quoting first helps Claude attend to the relevant content and disregard the remainder.

**Case study.** A sample prompt for a physician's assistant stacks this technique with others. Its opening states a role and a task:

```text
You are an AI physician's assistant. Your task is to help doctors diagnose possible patient illnesses.
```

Three `<document>` elements follow, indexed 1 to 3, for `patient_symptoms.txt`, `patient_records.txt` and `patient01_appt_history.txt`. The prompt ends with the working instruction:

```text
Find quotes from the patient records and appointment history that are relevant to diagnosing the patient's reported symptoms. Place these in <quotes> tags. Then, based on these quotes, list all information that would help the doctor diagnose the patient's symptoms. Place your diagnostic information in <info> tags.
```

**Points to retain.**

- The documents stand above the instruction. For inputs of 20k+ tokens, whether large documents or data-rich material, placing them near the top, ahead of the query, instructions and examples, improves performance across all models.
- The role is brief. Set in the system prompt, a role narrows Claude's behavior and tone to the application, and even one sentence makes a difference.